**Timeline: from prompt to PowerPoint file with an Agent Skill**

This sequence follows one Claude Messages API call, made with the Python SDK and `claude-opus-5-6`, that uses the pre-built `pptx` Agent Skill for creating presentations.

**1. The request is sent.** It combines three ingredients, and all of them are needed: a `model` that supports the code execution tool, the Skill listed in `container.skills`, and the code execution tool switched on in `tools`. The last one is there because Skills require code execution.

**2. Claude matches the task.** The user message reads "Create a presentation about renewable energy with 5 slides". It says nothing about a Skill, yet `claude-opus-5-6` links the request for a presentation to the PowerPoint Skill automatically.

**3. Full instructions load.** Skills use progressive disclosure, meaning that Claude takes in a Skill's content in levels. At the first level Claude has only the Skill's name and description. Once it judges the Skill relevant, it loads the complete instructions, and that is the second level.

**4. The Skill's code runs.** Claude executes it to build the slides, and the presentation is saved as a file in the code execution container.

**5. The response arrives.** With the result stored in `response`, one line shows the stop reason and how many content blocks came back:

```python
print(f"stop_reason={response.stop_reason}, blocks={len(response.content)}")
```

**6. The application collects the file.** The response refers to the presentation by file ID. Two steps remain for your code: pull that ID out of the response, then pass it to the Files API to download the document.